A worker that processes support tickets runs fine after each restart, then loses access to its Model Context Protocol (MCP) server some time later. The on-call engineer has been restarting it by hand. The code fetches one token at startup and keeps it indefinitely.

The worker authenticates through the MCP OAuth Client Credentials extension, which gives programs access tokens without a user. Client credentials tokens typically have shorter lifetimes than user-delegated tokens, the kind that a person grants by logging in. A client using the extension must therefore implement token refresh logic that obtains a new token before the current one expires. For clients built on the official MCP SDKs for TypeScript or Python, the built-in client credentials support handles token acquisition and refresh automatically.